**Change Management as the Limit on Enterprise AI: Quantium's Argument**

Change management is the work of getting the people in an organization to adopt new tools and new ways of working. Justin Spratt, Executive, AI Partnerships at the Australian AI and data analytics company Quantium, told Anthropic in a Q&A that this work, more than technology or demand, sets the pace of enterprise AI.

On demand, Spratt said that the appetite for agents over the next two to three years appeared to be exponential, and that someone must build and manage those agents so that economic value is delivered to the client. His conclusion was, "The constraint isn't demand. It's change management."

On technology, he was asked about enterprises that came out of 2025 worried about AI investments they had already made. He described C-level anxiety over pilots that didn't translate into value. In some cases, he said, big deals had landed without execution plans or transformation roadmaps attached. His summary was that "AI moves at the speed of culture": it can go only as fast as people can be brought to use it.

Quantium acted on that view by rolling Claude across its own organization first. Spratt reported that all 1,200 employees had Claude Enterprise and that weekly usage stood at 91%, a level he attributed to leadership using the tools and the rest of the organization following.

He said Quantium kept seeing the same pattern elsewhere. The organizations moving fastest and getting the most economic value from AI had leaders who used it for their own executive work and did not merely sponsor it for others. That observation gave rise to AI Executive Edge, Quantium's training masterclass for the C-suite, and leadership role-modeling and training sit at the centre of the firm's client work.